**Apart from contract and grant searches, does GovTribe give Claude anything on forecasts, agencies or defense?**

It does, through four tools in GovTribe's Claude marketplace listing. Three carry the federal label: `Search_Federal_Forecasts` for forecasts, `Search_Federal_Transactions` for transactions and `Search_Federal_Agencies` for agencies. The fourth, `Search_Major_Defense_Programs`, searches major defense programs. They sit beside the five federal contract tools and four federal grant tools in GovTribe, which is an integration for searching U.S. government procurement and spending data directly from Claude. The listing names tracking agency spending patterns as one of the things GovTribe lets users do.